**Who makes the Codetenet plugin, and where would I find it in the Claude marketplace?**

Codetenet is made by Kasadara Technology Solutions. In the Claude plugin marketplace it appears under two categories, Engineering and Code, so either one is a reasonable place to look when browsing. Its listing shows the developer tier Verified, a label the marketplace gives to plugins whose developers have had their identity verified by Anthropic. Kasadara Technology Solutions describes the plugin as a language-agnostic software engineering skill for AI coding agents, and the listing page carries an "Add to Claude" link for adding it.